**Q: I'm scripting an export for TRES's bulk transaction upload. What's the usual way people get the header wrong?**

The common mistake that the `tres-upload-tx-header-validation` skill (in the TRES Finance plugin for Claude Code) prevents is writing programmatic snake_case headers, meaning lowercase keys joined with underscores. The skill gives this example, which TRES Finance rejects:

```
year,month,day,time,wallet_address,third_party,network,direction,type,asset_identifier,amount,fiat_value,fiat_currency,hash,transfer_id,function_name,method_id
```

TRES wants human-readable display names with spaces and title case, so have your script write this row instead:

```
Year,Month,Day,Time,Organizational Wallet,Participating Wallet,Network,Direction,Financial Action,Asset Identifier,Amount,Fiat Value,Fiat Currency,Transaction Hash,Transfer ID,Function Name,Method ID
```

Use those names verbatim and keep them in that order.